What a proposal costs and how it pays back are among four financial points that a strategic brief must address in the chief of staff agent example from Anthropic's claude-cookbooks repository. The prompt lists them as "Cost/investment required", "ROI and payback period", "Impact on runway and burn rate" and "Financial risks and mitigation". The `financial-analyst` subagent supplies this material, which forms the Financial Analysis section of the `strategic-brief` slash command in that Claude Agent SDK example.